**Where the API-side retry is offered**

A logistics firm is deciding where to run the assistant that answers drivers' questions about cargo handling. One requirement is fixed: when the first model refuses, the service should try another model itself, with no retry logic in the app.

Server-side fallback meets that requirement by rerunning a refused Messages API request on a fallback model inside the same call. It is offered on two platforms, in beta on both: the Claude API and Claude Models on Google Cloud (Anthropic managed). Each request carries the `server-side-fallback-2026-07-01` beta and a `fallbacks` value, and uses a supported model such as `claude-sonnet-5-6` or `claude-opus-5-6`.

If the firm deploys on a platform other than those two, client-side fallback is the option to use. There the SDK performs the retry.